The Claude API's Create Workspace Member endpoint accepts four roles in a request, but the object it returns is defined with five. The extra value is `"workspace_billing"`, which joins `"workspace_user"`, `"workspace_restricted_developer"`, `"workspace_developer"` and `"workspace_admin"`. The request's role uses the type `NoBillingWorkspaceRole`, which leaves billing out. The five-value type is `WorkspaceRole`, used by the `workspace_role` field of the `WorkspaceMember` object.